**`isError = true` on `CallToolResult` (MCP Kotlin SDK)**

`isError = true` marks a `CallToolResult` as an error in the Model Context Protocol (MCP) Kotlin SDK, version 0.16.0. A tool execution handler, the lambda given to `server.addTool`, uses it for problems such as a missing parameter. The handler puts an explanatory message in a `TextContent` item and leaves early with the labeled return `return@addTool`, so the remaining tool logic is skipped.

```kotlin
val state = request.arguments?.get("state")?.jsonPrimitive?.content
    ?: return@addTool CallToolResult(
        content = listOf(TextContent("The 'state' parameter is required.")),
        isError = true,
    )
```